**Troubleshooting: attributes missing from Claude Code `tool_decision` events**

*Symptom:* some `claude_code.tool_decision` OpenTelemetry events from Claude Code lack `permission_mode`, `classifier_verdict` or `classifier_category`.

*Check the version.* All three attributes need v2.1.301 or later. `classifier_category`, the name of the policy or built-in rule behind an auto mode classifier block, also needs `OTEL_LOG_TOOL_DETAILS=1`. It was missing from blocks decided by server-side classifier review until v2.1.302, and from blocks that named a policy until v2.1.323.

*Check whether a verdict applies.* An empty `classifier_verdict` is expected when an allow or deny rule decided the call, when auto mode approved it without asking the classifier, when the classifier's Code Mode review of the code covered it, or when the user answered the prompt shown after repeated blocks.

*Check the attribute limit.* If `OTEL_LOGRECORD_ATTRIBUTE_COUNT_LIMIT` is lower than the number of attributes on the event, the OpenTelemetry SDK discards the ones Claude Code set last. They go before any others, in this order, with absent ones skipped:

1. `parent_agent_id`
2. `agent_id`
3. `request_id`
4. `permission_mode`
5. `classifier_category`
6. `classifier_verdict`

Items 4 to 6 follow this order from v2.1.302, and items 1 to 3 require v2.1.310 or later.

*Related symptom: `permission_mode` looks wrong.* The attribute holds the mode in force when the call's permission check began: `"default"`, `"plan"`, `"acceptEdits"`, `"bypassPermissions"`, `"dontAsk"` or `"auto"`. A user in manual mode shows up as `"default"`. A subagent's call shows the subagent's own mode, which can differ from the session's.